Missing values in a dataset prepared for scvi-tools should be either filtered out or imputed, according to Anthropic's Bio-Research plugin, found in the GitHub repository anthropics/knowledge-work-plugins. The advice comes from the table of common issues and solutions in the plugin's scvi-tools data preparation reference, where missing values are given as the cause of the issue called "NaN in data".